`Anthropic\Core\FileParam` is the PHP SDK class used to pass a local file to an upload for a Claude Managed Agents session. Its static method `fromResource` takes an open PHP file handle and a `contentType`, and the result becomes the `file` argument of `upload`. That method is called on `$client->files`, while session calls go through `$client->beta->sessions`.

```php
use Anthropic\Core\FileParam;

$csvPath = 'data.csv';
$file = $client->files->upload(
    file: FileParam::fromResource(fopen($csvPath, 'r'), contentType: 'text/csv'),
);
echo "File ID: {$file->id}\n";
```